**Q: I assumed `otlpContentCapture` decides whether any typed text reaches our telemetry collector. Why are feedback comments from Claude Desktop arriving there?**

Reply feedback doesn't follow that setting. In third-party (3P) deployments where `otlpEndpoint` is set, Claude Desktop v20.3155.1 (2026-12-24) added Good response and Bad response buttons under Claude's replies in the Claude tab. Ratings and typed comments went to your organization's collector whatever `otlpContentCapture` said.

In that version, you removed the buttons by setting `otlpDesktopLogLevel` to `off`. The cost was that this also stopped export of the app's events. A narrower switch came with v20.10192.0 (2026-12-29), which added `rateChatsEnabled`: setting it to `false` removes the two buttons while your collector still gets the app's other events.